Both of a music festival's internal MCP (Model Context Protocol) servers, one for performers and one for food vendors, offer a tool called `search`. The organizers want one Claude Managed Agents (beta) agent to use both, with a self-hosted sandbox worker serving them as custom tools.

Automatic conversion causes a collision here. The SDK's MCP helpers, such as Python's `async_mcp_tool()`, keep the server's tool names, while a custom tool's `name` must be unique within the agent.

Write the wrapper yourself and give it a prefixed name. Declare that name on the agent:

```json
{
  "type": "custom",
  "name": "vendors_search",
  "description": "Search the food vendor directory.",
  "input_schema": {
    "type": "object",
    "properties": { "query": { "type": "string" } },
    "required": ["query"]
  }
}
```

Register an implementation named `vendors_search` with the worker, and have it call the vendor server's original `search` tool. Pick any valid prefix except the reserved `mcp__` and `ant__`.